# Code review: a dependency-install script for a Claude Code SessionStart hook

The pull request adds `scripts/install_pkgs.sh`, called by a SessionStart hook in `.claude/settings.json` whenever a Claude Code session starts or resumes. The `CLAUDE_CODE_REMOTE` check limits it to cloud sessions.

```bash
#!/bin/bash
if [ "$CLAUDE_CODE_REMOTE" != "true" ]; then
  exit 0
fi
cd "$CLAUDE_PROJECT_DIR" || exit 1
npm install
pip install -r requirements.txt
exit 0
```

**Startup time.** `npm install` runs unconditionally. Setup scripts gain from environment caching, but hooks execute on every start and resume, so each session pays this delay. Skip the install when nothing changed:

```bash
hashes=node_modules/.install_pkgs.sha256

if ! sha256sum --check --status "$hashes" 2>/dev/null; then
  rm -f "$hashes"
  if npm install; then
    sha256sum scripts/install_pkgs.sh package.json package-lock.json > "$hashes" || rm -f "$hashes"
  fi
fi
```

The `pip` line can stay, since pip skips requirements that are already satisfied.

**Network access.** Both installs must reach package registries, so this hook fails in an environment set to **None**. Under **Limited** access with **Allow package managers** checked, registry.npmjs.org, pypi.org and files.pythonhosted.org are on the default allowlist. Organizations with the unified HIPAA configuration applied have separate network rules.

**Planned services in other languages.** The same default list covers registry.yarnpkg.com and jsr.io, rubygems.org, crates.io and rustup.rs, proxy.golang.org and sum.golang.org, and the JVM hosts repo1.maven.org, maven.google.com, services.gradle.org and plugins.gradle.org. For Go, note that `go get` can still fail for a module with those hosts allowed.

**Switching to Bun later.** The description proposes this as a follow-up. In Anthropic-hosted environments, the session VM's outbound traffic passes through a security proxy, and Bun is among the package managers that don't work correctly with it.